**I always understood that Claude has one platform-wide default for `effort`. Am I out of date?**

That belief will mislead you. The default `effort` differs by Claude model. A Claude API request that leaves `effort` unset uses the default of whichever model it targets, so after a model change the same request can run one level higher or one level lower than before, with no edit to your effort settings.

When you profile spend or plan a migration, look up the default for both the old and the new model in current documentation or the live Models API. Per-model defaults change across releases, as does whether a model accepts `effort` and at which levels, so don't rely on a remembered value.